**Can Claude supply a moving story for our year-end appeal?**

*I was hoping Claude for Nonprofits would just come up with a touching anecdote and some stats for our appeal letter.*

The material should come from you. With the /donor-and-funder-relations skill in Claude Cowork, you share your gift records and one story from your program, and it must be a story that the person in it has agreed to share. Claude builds the year-end appeal on those two inputs. When the draft comes back, read it looking for any figure or story that you didn't hand over. If you spot one and Claude can't cite a source for it, cut it from the appeal.